Ravi, a staff engineer at a payments startup, is thinking through long Claude Code runs in which Claude calls tool after tool and nobody types anything. His team's Claude apps gateway marks only the newest prompt for Bedrock's filters, and he wonders what gets marked when there is no new prompt.

The setting in question is `input_tagging: last_message` in the Bedrock upstream's `guardrail` block, available with Claude Code v2.1.316 or later on the gateway server:

```yaml
    guardrail:
      id: gr-abc123
      version: "1"
      input_tagging: last_message
```

It normally adds Amazon Bedrock guardrail input tags to the `user` messages since Claude's last reply, and a tool call counts as a reply. If those `user` messages hold no text to tag, the gateway tags the mid-conversation system messages since that reply instead. Ravi shouldn't count on the guardrail to evaluate the tool results themselves.